**Engineering manager here. Can I see commits, PRs and how often devs accept Claude Code's edits, per person?**

You can, through `claude_code_metrics` on the Claude API's List User Activity endpoint (`GET /v1/organizations/analytics/users`), provided you have a Claude Enterprise plan and a key with the `read:analytics` scope. The object has two parts.

`core_metrics` holds `commit_count`, `pull_request_count`, `distinct_session_count`, `artifacts_created_count` and `lines_of_code`, the last of which splits into `added_count` and `removed_count`.

`tool_actions` answers the acceptance question. It has entries for `edit_tool`, `multi_edit_tool`, `notebook_edit_tool` and `write_tool`, and all four share this shape:

```json
"edit_tool": {
  "accepted_count": 0,
  "rejected_count": 0
}
```

Accepted edits for the edit tool, for example, are at `claude_code_metrics.tool_actions.edit_tool.accepted_count`.